**Questions from an investment team about Claude Skills**

These answers draw on the Claude Cookbook notebook "Claude Skills for financial applications", published October 15, 2025, which uses the Anthropic Python SDK (2.0.0 or later) and `claude-sonnet-5-5` with Claude's Excel, PowerPoint and PDF Skills.

*Can Skills help with portfolio work?*
Yes. Portfolio analysis is one of the notebook's three use cases. It develops analytics workbooks for a portfolio, implements risk metrics and rebalancing tools, and creates investment committee presentations. The committee deck comes from the PowerPoint Skill through the notebook's helper function, `create_skills_message`:

```python
investment_response, investment_results = create_skills_message(
    client,
    investment_deck_prompt,
    [{"type": "anthropic", "skill_id": "pptx", "version": "latest"}],
    prefix="investment_committee_",
)
```

*How much time does this save?*
The notebook's takeaway is minutes instead of hours: Skills simplify the creation of financial documents that would take hours to produce manually.

*Are the files good enough to circulate?*
Documents made with the Excel, PowerPoint and PDF Skills are described there as professional-grade and immediately usable in business contexts.

*What if we want our own templates or a skill for our own methods?*
That is the subject of the next notebook in the series, Notebook 3, titled "Custom Skills Development". It teaches how to build specialized financial skills of your own, how to create templates specific to a company, and how to implement advanced automation.

*What can we try first?*
The notebook suggests creating a custom portfolio with different asset classes, or building a pipeline for your specific reporting needs.